**Switching one tool on or off regardless of the default**

An agent's web search or write tool can differ from the toolset-wide default: available to Claude when the default is off, or withheld when the default is on. The per-tool value wins over `default_config`. For a Managed Agents agent on Amazon Bedrock managed with the Anthropic Terraform provider, that switch is the Boolean `enabled`, set inside `web_search` or `write` under `tools.agent_toolset_20260401.configs` in the `anthropic_beta_bedrock_agent` resource.

```terraform
write = {
  enabled = true
}
```